**What Disable API Key returns**

Disable API Key, the Claude API endpoint at `POST /v1/organizations/api_keys/{api_key_id}/disable`, responds with an `APIKey` object describing the key. The object has eleven fields: `type`, `id`, `created_at`, `created_by`, `expires_at`, `key_type`, `name`, `partial_key_hint`, `principal`, `scope` and `status`. The value of `type` is always `"api_key"`.